The **Allow tool call?** prompt of `ant beta:sessions connect` (ant CLI 1.32.0 or later) offers three answers for a pending tool call in a Claude Managed Agents session: **Yes**, **No**, and **No, and tell the agent why**. The CLI sends your selection as a `user.tool_confirmation` event. Any reason that you type becomes the event's `deny_message`.